**My understanding is that Claude won't decide whether a supplier is allowed to receive controlled drawings. Correct?**

Correct, as far as the instructions in the `supplier-quote-request` skill go. This skill in the Claude for Manufacturing plugin says: "Do not assess eligibility." Whether a given supplier may receive controlled technical data is a compliance determination, and it has a named owner at the plant. The skill defines its own job more narrowly as three actions: notice the restricted data, stop, and route the matter to that owner. In practice Claude is told to report what it found and where, and to state the open question, usually about the supplier's registration and whether an export authorization covers the disclosure, without ruling on the answer.